**Borrowing a friend's setup that doesn't apply**

A developer building a crop-yield reporting tool asks a friend how she runs agent jobs on her own servers. She sends a short Python script that uses the SDK's ready-made worker class. His company, however, uses Claude Models on Google Cloud (Anthropic managed).

That detail changes the answer. For self-hosted Claude Managed Agents (beta), users of Claude Models on Google Cloud (Anthropic managed) implement their own worker instead of using the `ant` CLI worker or an SDK worker such as Python's `EnvironmentWorker`.

A worker is the process that claims queued work, and a custom one calls the Environments Work endpoints directly. Among other duties, it acknowledges each work item, sends heartbeats, downloads the agent's skills, runs only tool calls the permission policy allows, returns results as events, and stops the item. The worker source in the Python, TypeScript and Go SDKs serves as his reference.